**My self-view is black in a Zoom Video SDK app. That has to be a browser performance thing, doesn't it?**

The Video SDK triage intake in the Zoom plugin for Claude points elsewhere. It says that video not rendering, or a black self-view, is often down to browser or device permissions or to lifecycle ordering. The word is "often", so those are the likely causes and others remain possible.

Browser differences come up under a separate symptom category in the same intake: performance, latency and freezing, where it notes that they matter. For a black self-view, look first at permissions and lifecycle ordering. For a session that lags or freezes, take note of which browser is involved.